**Advisor tool: what happens after the executor calls it**

The advisor tool (beta, Claude Messages API) runs its advisor model on Anthropic's servers. After the executor model, the one performing the task, makes the call, Anthropic starts a separate inference pass for the advisor and gives it the executor's transcript as quoted context. The advisor's response goes back to the executor as an `advisor_tool_result` block. The executor then continues generating, informed by the advice it received.